A small team generates weekly sales reports with a hand-written loop that calls Claude, runs tools and repeats. They want to hand that loop to Claude Managed Agents (beta) and need an order of work.

The migration opens with three steps. First, create an environment that has the networking and runtimes the agent needs. Second, carry the system prompt and tool selection over to an agent definition. Third, replace the loop by creating a session (`POST /v1/sessions`) and streaming its events (`GET /v1/sessions/{session_id}/events/stream`). In the Python SDK, with `agent` and `environment` already created:

```python
session = client.beta.sessions.create(
    agent={"type": "agent", "id": agent.id, "version": agent.version},
    environment_id=environment.id,
)

with client.beta.sessions.events.stream(session.id) as stream:
    client.beta.sessions.events.send(
        session.id,
        events=[{
            "type": "user.message",
            "content": [{"type": "text", "text": "Write the weekly report."}],
        }],
    )
    for event in stream:
        if event.type == "session.status_idle":
            break
```

The session emits `session.status_idle` when the agent has nothing more to do.